Configuration overrides in the Claude Messages API browser toolset are defined action by action, each in a separate object. The `key` action, which presses a key or chord, has one. So do `hover`, which moves the cursor without clicking, and `javascript_exec`, which runs JavaScript in the page context. The objects are named after their actions:

```
key               BrowserKeyConfig
hover             BrowserHoverConfig
javascript_exec   BrowserJavaScriptExecConfig
```